**Reading and writing in the Wingspan plugin for Claude: a comparison**

Four components of the Wingspan plugin for Claude can be compared along two lines: whether they concern contractors or payments, and whether they look information up or create something in Wingspan.

| Component | Subject | What it does | Sample request |
|---|---|---|---|
| finding-contractors | Contractors | Finds, filters and inspects them | "who do we pay" |
| onboarding-contractors | Contractors | Adds, assigns and invites them | "add these contractors" |
| checking-payments | Payments | Looks up amounts owed and what happened to a payment | "how much is outstanding" |
| creating-draft-payables | Payments | Creates draft payables | "record these payments" |

On the contractor side, finding-contractors examines the contractors a company pays through Wingspan, and its reach includes whose onboarding paperwork remains outstanding and which licenses they share. Its counterpart, onboarding-contractors, makes changes: contractors are added to Wingspan, assigned to an existing engagement and sent their invites.

On the payment side, checking-payments reports what the company owes its contractors through Wingspan and what has happened to a given payment, so it also suits "what do we owe" and "what did we pay last month". Its counterpart, creating-draft-payables, creates draft payables, which are new payment obligations to contractors. Nothing is paid when it does so.

One further component applies to both the lookups and the changes. The using-wingspan-tools component contains the rules shared by every Wingspan tool call, and its description says to load it before any such call. The rules deal with ids, with paging, with previewing a write, and with what the tools cannot do.